After a hackathon, a platform administrator has a pile of experimental add-ons that colleagues registered with Anthropic's API. Her only record is a hand-kept spreadsheet. She would like a small Go command that shows what really exists and removes the leftovers.

Those add-ons are skills, and the Anthropic Go SDK manages them through the beta `client.Beta.Skills` methods. `List` calls GET /v1/skills and returns `*pagination.PageCursor[anthropic.BetaSkill]`, a page of skill objects, which replaces the spreadsheet. `Delete` calls DELETE /v1/skills/{skill_id} for one skill and returns `*anthropic.BetaDeletedSkill`.

```go
// listParams is an anthropic.BetaSkillListParams
page, err := client.Beta.Skills.List(ctx, listParams)

// body is an anthropic.BetaSkillDeleteParams
gone, err := client.Beta.Skills.Delete(ctx, skillID, body)
```

`List` needs just the context and its params value. `Delete` adds the skill ID string between the two. Each returns an `error` as its second value.